**Q: A deploy added one entry to `tools` while conversations were still open. It has `defer_loading: true` and hasn't been referenced. I assumed any new tool kills old thinking. Right?**

Not in this case. The Claude API's preserved-thinking prefix check verifies that the conversation before a replayed `thinking` block is unchanged, and an added deferred tool that nothing has referenced yet doesn't count as a change. An entry like this is safe to add:

```json
{
  "name": "export_report",
  "description": "Export a report as CSV",
  "input_schema": {"type": "object"},
  "defer_loading": true
}
```

Both conditions matter: the tool carries `defer_loading: true`, and nothing has referenced it so far. The exemption covers only that combination, so don't extend it to an ordinary tool or to a deferred tool that is already referenced.